`claude-haiku-4-5`, `claude-haiku-4-5-20251001` and `claude-haiku-4-5@20251001` are the Claude Haiku 4.5 IDs that give way to `claude-haiku-5-5` during a move to Claude Haiku 5.5. The Claude API accepts the first two. Claude Platform on AWS and Microsoft Foundry use the undated `claude-haiku-4-5`. Claude Models on Google Cloud uses `claude-haiku-4-5-20251001` when Anthropic managed and `claude-haiku-4-5@20251001` when Google managed. Amazon Bedrock has its own prefixed IDs and is handled separately.